A mobile developer embeds Zoom meetings in a fitness coaching app, and his server also calls Zoom to manage data. He reused one credential for both jobs, and one of them fails.

The Zoom plugin for Claude, published in Anthropic's knowledge-work-plugins repository, offers a rule of thumb in its token troubleshooting guide. Zoom REST calls generally require OAuth access tokens, either Server-to-Server (S2S) or user-based depending on the endpoint. SDK join flows, where the app joins a session through a Zoom SDK, require an SDK JWT or signature, plus product-specific tokens in some cases.

So the two jobs draw on different credentials. He checks that his server's REST requests carry an OAuth access token of the kind each endpoint expects, and that the join flow carries the SDK JWT or signature along with any product-specific token it needs.